**How do I let a coworker use the skill I made?**

*I have the `developer` role on our self-hosted Claude Managed Agents server. I sent my teammate a skill's ID, and the server treats it as if it doesn't exist. Where's the share option?*

There isn't one for your role. A caller with `developer` or `user` can't share a resource with another caller or with a group.

What your teammate saw is expected if they also hold one of those roles. A resource that someone else created is left out of their lists, and requesting its ID returns the same answer as requesting an unknown ID. The same hiding applies to everything created with the server API key, the shared administrator key, before single sign-on was turned on.